For a year, the two leads of an invoice-scanning product have left blunt notes on their security sign-offs in claude.ai. Now they plan to let a support engineer look at the review, assuming that a newcomer with limited rights sees only notes written from today onward.

The Security posture page does not work that way. A member's role does not change which comments the page displays. Anyone given **Can view** or **Can manage**, the two settings in a custom role's **Security posture** row, sees every comment that the page displays to an Owner. That includes comments saved by other members and comments saved before the member got access.

Giving the support engineer **Can view** therefore opens all of those comments. The leads should reread what they wrote before assigning the role.